**The two-agent pattern in the Autonomous Coding Agent Demo**

Anthropic's claude-quickstarts repository on GitHub contains a folder named `autonomous-coding`, which holds the Autonomous Coding Agent Demo. The demo is a minimal harness that demonstrates long-running autonomous coding with the Claude Agent SDK. It divides the work between two agents, an initializer and a coding agent, and this pair can build complete applications over multiple sessions.

The Initializer Agent works in session 1. It reads the application specification in `app_spec.txt` and creates `feature_list.json`, a file of 200 test cases. During the same session it sets up the project structure and initializes git.

From session 2 onward the Coding Agent does the work. It picks up where the previous session left off, implements features one by one, and marks them as passing in `feature_list.json`. That file therefore links the two roles: the first agent writes it, and the second agent updates it. The demo's README calls it the source of truth.

After a run, the generated project directory contains these items:

- `feature_list.json`, the test cases
- `app_spec.txt`, a copy of the specification
- `init.sh`, an environment setup script
- `claude-progress.txt`, the session progress notes
- `.claude_settings.json`, the security settings
- the generated application code